**Testing your own decisions about delegating to AI**

Imagine a peer questioning your choice about handing work to AI, and consider whether you could defend it. Then recall which of the three checks for responsible delegation, Creation, Transparency or Deployment Diligence, you were tempted to leave out, and think about what the temptation reveals. These two self-checks are the lesson reflection for Delegation and Diligence in Claude Academy's AI Fluency for Creative Work course.